Every engineer at Beatriz's company keeps repositories under `~/work`. As the platform administrator, she wants Claude Code's sandboxed commands limited in what they read from home directories, with `~/work` open, and she doesn't want personal or repository settings to add exceptions.

Three `sandbox.filesystem` keys in `managed-settings.json` express that policy:

```json
{
  "sandbox": {
    "filesystem": {
      "denyRead": ["~/"],
      "allowRead": ["~/work"],
      "allowManagedReadPathsOnly": true
    }
  }
}
```

`denyRead` limits what sandboxed commands can read in the home directory. `allowRead` makes `~/work` readable again. `allowManagedReadPathsOnly`, which is valid only in managed settings, tells Claude Code to ignore `allowRead` entries from other settings files, while `denyRead` entries from those files still merge in. On Linux and WSL2, a session's working directory and paths granted write access stay readable even when they sit inside `~/`.